**Recording Bot (Zoom Meeting SDK for Linux)**

The Recording Bot is Scenario 2 in the Meeting SDK Linux guide of the Zoom plugin, a partner-built Claude plugin in Anthropic's `knowledge-work-plugins` repository. Its goal is to record meetings with synchronized audio and video. The bot joins the meeting, calls StartRawRecording, and subscribes to both audio and video. It writes YUV420 video to `video.yuv` and PCM audio to `audio.pcm`, then merges the two files with FFmpeg into `output.mp4`.